After connecting an IAM role under **Cloud roles** in Claude Tag, Sofia, a DevOps administrator, ran her test in a direct message with `@Claude`. The reply was a 403 starting `request blocked: federated connections work only in agent sessions`.

Federated connections such as this AWS role connection work only in agent sessions, and a direct message is a personal session. Sofia should repeat the test from a new thread in a Slack channel where the connection applies. With `sts.amazonaws.com` temporarily listed under **Allowed hosts**, she can ask Claude to run:

```text
curl -sS -o /tmp/resp.txt -w '%{http_code}' 'https://sts.amazonaws.com/?Action=GetCallerIdentity&Version=2011-06-15'
```

A 200 status shows the sign-in worked. She then removes `sts.amazonaws.com` from the allowed hosts, because while it is listed Claude can send any STS request signed with the role's credentials.